**Q: I want people to join Zoom meetings without leaving my web app. Does Zoom have something for that, and how much say do I get over how it looks?**

Yes, the Zoom Meeting SDK for Web is built for this. The Meeting SDK web reference in the Zoom plugin, a partner-built Claude plugin in the anthropics/knowledge-work-plugins GitHub repository, describes it as embedding the full Zoom meeting experience into your web application. You get two view options. Component View gives you UI components that you embed in your own layout. Client View gives you a full-page Zoom meeting with the standard Zoom interface. How much control you have over the look depends on which of the two views you pick.